**We might deploy Claude on a few different clouds next year. Before I sketch the Go module layout, is there one Anthropic package per provider?**

Yes. The Anthropic Go SDK lives at `github.com/anthropics/anthropic-sdk-go/v2`, and each cloud platform gets its own subpackage beneath that path:

- `vertex`: Claude Models on Google Cloud (Google managed)
- `googlecloud`: Claude Models on Google Cloud (Anthropic managed), beta
- `bedrock`: Amazon Bedrock
- `aws`: Claude Platform on AWS, beta
- `foundry`: Microsoft Foundry

Google Cloud and AWS each map to two packages, so the cloud vendor's name is not enough to choose an import; you need to know which offering you are on. For planning, keep in mind that the `aws` and `googlecloud` clients are the two still in beta.

```go
import "github.com/anthropics/anthropic-sdk-go/v2/foundry"
```